**Q: Our Claude Mythos 5.2 computer use agent ran on Amazon Bedrock with `computer_20251124`. We're adding Claude Models on Google Cloud (Anthropic managed) as a second platform. Can both share one tool definition?**

Not with that version. Bedrock is the exception: it is the only platform where Claude Mythos 5.2 and Claude Fable 5.2 don't reject `computer_20251124`. Both models reject it everywhere else, and Claude Models on Google Cloud (Anthropic managed) is included, so a definition that passed on Bedrock will be refused there.

Computer use as a feature does work on the Anthropic-managed Google Cloud platform. Which tool versions it accepts overall is unconfirmed, so test the version that you choose for Claude Mythos 5.2 or Claude Fable 5.2 before relying on it.